**Worked example: testing sign-in and tools for a tunneled MCP server in Claude Enterprise**

Priya runs a documents MCP server that Claude reaches through an MCP tunnel at `https://docs.abc123.tunnel.anthropic.com/mcp`. This address is the connector URL: the server's tunnel hostname plus its path. Her company's OAuth authorization server is private, so it has a tunnel route too. An Owner has added the connector with **Tunnel OAuth configuration** turned on, a setting that stores the OAuth endpoint URLs on the connector itself.

Her verification has two parts, one for sign-in and one for tools.

*Sign-in.* Priya opens her own connector settings in claude.ai and connects the documents connector. She signs in with the company's identity provider and approves access. Next she checks whether the connector appears as connected. Had it not, she would have taken the symptom that she observed to the sign-in troubleshooting entries for MCP tunnels and looked for the matching one. In her case the status is connected, so she moves on.

*Tools.* So far Priya has exercised the OAuth flow and has not used anything that the MCP server offers. To cover the server's tools as well, she tests the tunnel with a tool call, which is a separate check from connecting.

Her handover note records both results on their own lines: OAuth sign-in completed from her connector settings, and a tool call to the documents server made through the tunnel.